Once a Java program has its runnable tools, it needs something that sends the request to the Claude API, executes the tools Claude asks for and returns the results. The request names a model, a token limit, a user message and the tools, and it uses the beta variant of the parameters class, `com.anthropic.models.beta.messages.MessageCreateParams`. Passing it to the Java SDK's `toolRunner` method on `client.beta().messages()` produces a `BetaToolRunner` (beta), which is iterable over `BetaMessage`.

```java
MessageCreateParams params = MessageCreateParams.builder()
    .model(Model.CLAUDE_OPUS_5_6)
    .maxTokens(1024)
    .addUserMessage("What's 40 + 2, and is it sunny in Rome?")
    .addTool(getWeather)
    .addTool(calculateSum)
    .build();

BetaToolRunner runner = client.beta().messages().toolRunner(params);
for (BetaMessage message : runner) {
    IO.println(message);
}
```